The sandbox virtual machine is where shell commands run in Chat and Cowork on Claude Desktop for Claude for Government. It is a dedicated local virtual machine, and commands inside it have limited write access to the device: only the attached folders and the task's working folder. A command can write elsewhere within the virtual machine, for example under `/tmp`, but such a file does not appear in any folder on the device.